Some incoming correspondence deserves to be tracked as a matter in its own right. In Anthropic's Litigation Counsel Plugin (litigation-legal, in the GitHub repository anthropics/claude-for-legal), a new matter is created in that case, and the matter's `matter.md` file carries a cross-link back to the item's folder, `inbound/[slug]/`. The route from triage to the new matter is a handoff, with fields already pre-populated, to the command `/matter-intake`.